Five minutes before a stand-up, a project manager named Noor needs a short summary of a legacy migration and a clear instruction for the developer.

The `modernize-status` command in the Code Modernization plugin for Claude Code ends with a three-line verdict that fits. **Where you are** gives the furthest completed stage and how much it covers, for example "mapped 100%, 2 of 14 modules transformed, 1 proven". **What is stale** names outdated artifacts, or says "nothing". **Next command** gives the single most useful next step as the exact command line to paste, with a one-line reason. Noor reads the first two lines aloud at the meeting and forwards the third to the developer, who can paste it as written.